Months ago someone at Mei-Ling's research lab registered a cloud bucket with the lab's Claude organization and labelled it "test2". The bucket is now active, the label confuses new staff, and she is unsure whether it can still be changed.

It can. A bucket registered from the organization's own cloud account is called External Storage in the Claude API, and the beta Organization endpoints include Update External Storage:

```
POST /v1/organizations/external_storage/{external_storage_id}
```

This call either renames the External Storage or clears its name. It works in any status, so it makes no difference whether the storage is pending configuration, available, active or draining. Mei-Ling has no status to wait for: she sends the `POST` with the storage's ID in the path and gives it a clearer name.